While tidying up a product-description generator for an online furniture shop, a developer merged two branches. One teammate had added backup models as a parameter on the request. Another had installed automatic retrying on the shared client. After the merge, the SDK throws an error saying that `fallbacks` isn't supported with the middleware, and no request goes out.

Two Claude Platform mechanisms are colliding. The `fallbacks` request parameter does the same job as client-side fallback, the beta SDK middleware that retries a refused request on listed models. Because they overlap, the SDK raises the error before it sends anything.

Each request has to use just one of them. The developer can delete `fallbacks` from the request and let the middleware do the retrying. Alternatively, she can keep `fallbacks` and send that request from a client that has no middleware.